**`event: agent.message` and the JSON line beneath it**

`event: agent.message` is the first line of an agent reply in the server-sent events (SSE) stream of a Claude Managed Agents session (beta `managed-agents-2026-04-01`). Each SSE message pairs such an `event:` line with a `data:` line containing JSON:

```
event: agent.message
data: {"type":"agent.message","id":"sevt_...","content":[{"type":"text","text":"I'll review..."}],"processed_at":"..."}
```

The JSON repeats the event type, and its `id` begins with `sevt_`, the prefix of session event IDs.